# Design Note: A Monitoring Panel for Claude Managed Agents Threads

**Goal.** Display the state of every thread in a Claude Managed Agents multiagent session (beta, `managed-agents-2026-04-01`), where a coordinator and its subagents each run in a thread, an isolated event stream, and show live text for any subagent the user selects.

**Rows come from the session stream.** It delivers `session.thread_created`, `session.thread_status_running`, `session.thread_status_idle`, `session.thread_status_rescheduled` and `session.thread_status_terminated`. Every one includes `session_thread_id` and `agent_name`, so the panel keys rows on the first and labels them with the second.

**Ended threads get a neutral label.** Termination may come from an unrecoverable error, but it also occurs when a thread is archived, or when the consultation thread of an advisor (a model the primary thread consults mid-turn) closes after its consultation. The panel shows "ended" and avoids "failed".

**The budget is drawn once.** A session budget is one cap shared by all threads, so the panel has a single gauge and no per-row limits. Its amount is in cents ("500" is $5), and each thread's usage is priced at the model that served it.

**Mixed states near the cap are expected.** Threads stop separately with `stop_reason: budget_reached`, so one row may read paused while its neighbor completes an in-flight request. At the session level, a thread waiting on `requires_action` takes precedence over the cap, and the panel's header follows that order.

**Live text needs extra connections.** Session-stream previews cover the primary thread, the coordinator's, and nothing else, whatever parameters are sent. Selecting a subagent therefore opens that child's stream, where its previews are delivered. Each such connection keeps its own accumulator for assembling deltas, and its read loop ends on `session.thread_status_idle`.